**Q: Which Python SDK release brought in thinking? I assumed it shipped with the Claude 4 models.**

It arrived about three months earlier. Version 0.47.0 of the Anthropic Python SDK, released on 2025-02-24, added Claude 3.7 together with support for thinking, while the Claude 4 models came in version 0.52.0 on 2025-05-22. The 0.47.0 release also included two client changes that had nothing to do with models: it added more status exceptions, and it allowed `NotGiven` to be passed for the request body. If your code depends on thinking, on those additional exceptions or on passing `NotGiven` as the body, 0.47.0 is the earliest release that has them.